The prerequisites for onboarding a customer to Enterprise Frontier Safeguards (EFS) on Claude Platform number four:

- **Setup:** the platform's organization is already set up to offer EFS.
- **Eligibility list:** the newest version of Anthropic's list is at hand.
- **Matching script:** the Anthropic account team has supplied the script and its instructions.
- **Credential:** a credential for onboarding calls exists, issued from the organization that carries the customers' traffic and holding the Developer role or higher.